After a successful change to a Claude Managed Agents session, the HTTP 200 response carries the session itself. In Anthropic's example it includes identifiers (`id`, `environment_id`, `deployment_id`, `vault_ids`), timestamps (`created_at`, `updated_at`, `archived_at`), settings (`agent`, `async_tools`, `budget`, `metadata`, `title`, `resources`) and state (`status`, `stats`, `usage`, `outcome_evaluations`), plus `type` set to `"session"`. That object is a `BetaManagedAgentsSession`, the return type of the beta Update Session endpoint, `POST /v1/sessions/{session_id}`.